**Q: Our team writes documentation in YouTrack as well as tracking issues there. Does the Claude plugin ignore the knowledge base?**

It doesn't. The YouTrack plugin for Claude has four tools for knowledge base articles: `create_article`, `get_article`, `search_articles` and `update_article`. Between them, Claude can write a new article, retrieve one, search across articles and revise an existing one. The plugin's description in the Claude marketplace names this capability directly, saying that Claude can "search or update knowledge base articles," alongside issue work such as managing comments and logging time.